Not every tool call in a Claude Messages API response should be executed. If the output failed to match the schema that you supplied, which happens only rarely, throw the response away and leave its tool calls unrun. An application recognizes the case by checking `stop_reason`, the field that explains why Claude stopped generating, for the value `schema_enforcement_failed`.